# Who reviews Claude's actions in Auto mode on Bedrock Mantle

Claude Desktop on 3P (third-party inference) can reach Claude models through Amazon Bedrock Mantle, Amazon Bedrock's Anthropic-native API surface. When a user works in **Auto mode**, a safety check examines what Claude is about to do and blocks the actions it considers risky. Two different parties can perform that check.

**The model provider.** Sessions ask the provider for the review. Every request that asks for it also describes the session to the provider, including details such as folder paths and a user name.

**Claude Code.** Claude Desktop's sessions run on Claude Code, which carries a built-in safety check of its own. It acts as a fallback and reviews actions when the provider doesn't.

Announcements about this topic use shorter labels for the same two things:

| Term in announcements | Meaning |
| - | - |
| "client-side checks" | Claude Code's built-in safety check |
| "server-side checks" | The model provider's review |

## The fallback has an end date

The built-in safety check ends on February 16, 2027, at 10 AM Pacific Time (18:00 UTC). The date applies to all organizations.

From that moment, the behavior of a session depends on whether the provider answers. A session that gets the provider's review works as it did before. Where an action needs a review and none arrives, the built-in check no longer fills the gap, so the action waits for a user's approval or doesn't run. An administrator who wants Auto mode to keep working on Mantle therefore needs to know, before the deadline, whether the provider reviews actions for each model on offer.